**Customize → Connectors in Claude Cowork**

Customize → Connectors is where Claude Cowork is connected to systems such as Salesforce and Google Drive so that it can work with them directly. The user controls permissions and access. For call theme analysis, the Salesforce connector lets Cowork read the call notes logged to an opportunity, which ties the themes back to specific accounts.